When a Python program wants to print Claude's reasoning as an agent works, the thinking blocks in the Messages API response need text in them. A request to `claude-opus-5-6` with adaptive thinking asks for that text as follows:

```python
response = client.messages.create(
    model="claude-opus-5-6",
    max_tokens=16000,
    thinking={"type": "adaptive", "display": "summarized"},
    messages=messages,
)
```

The setting responsible is `display`, given the value `"summarized"` within the `thinking` parameter. In this call, `client` is an `anthropic.Anthropic()` instance and `messages` holds the conversation.